Staging and production for a theater's Ruby subtitle generator use different workspaces on Claude Platform on AWS. The developer has been hunting for a separate gem to install and would like to avoid hard-coding either workspace in the source code.

There is no separate Anthropic gem to find. The Anthropic Ruby SDK supports Claude Platform on AWS through `Anthropic::AWSClient`, which is part of the main `anthropic` gem and is available in beta. It requires one more dependency, the `aws-sdk-core` gem.

The workspace ID reaches the client in either of two ways. The first is the `workspace_id:` constructor argument:

```ruby
client = Anthropic::AWSClient.new(workspace_id: "your-workspace-id")
```

The second is the `ANTHROPIC_AWS_WORKSPACE_ID` environment variable. That option suits the theater, since staging and production can each set their own value while running identical code.